Was it the stock lookup, the instructions or the judge? A warehouse team's Claude agent told a test user that an item was unavailable, received a passing grade, and left the developer unsure what happened along the way.

The `report.html` file produced in the build-eval workflow (`/claude-api build-eval`) leads to the answer, and the route depends on which kind of report was built.

With the **full viewer**, the developer opens the Transcripts tab and clicks into the case. It shows the full exchange, meaning the system prompt, every tool call and result, and the model's response, alongside the grade and the judge's reasoning.

With the **lite report**, each per-case row links to its trace file, and the exchange is read there. When reviewing a pilot, opening two or three of those files shows what the grades were based on.